**Testing a run before the schedule starts**

Before a scheduled agent is switched on, its owner can trigger one run by hand and inspect three things: the final message, the list of unreadable sources and the run record. In the Daily brief quickstart on Claude Managed Agents, the script that launches such a run, waits and prints those results is `scripts/run.sh`. A satisfactory result is followed by unpausing the deployment, whose `depl_` ID appeared in the setup output:

```bash
ant beta:deployments unpause --deployment-id <the depl_ id setup printed>
```